One faster setup for a meeting summarizer on the Claude API scored a hair above the quality bar on the team's eval. Another landed a hair below. The developer is ready to ship the first and discard the second.

Under the rules of a measured latency search, the staged comparison of many changes on an eval, neither call is made yet, because the quality test cuts both ways. Noise is the gap seen when the current setup ran twice on the same tasks. A configuration (a combination of model, effort and thinking) whose point estimate falls within that noise of the bar gets another pass over the tasks before it is passed or failed. If it remains inside the noise after the extra pass, the report lists it as undecided.